# Comparing the Three Zoom QSS API Operations

The QSS reference in the partner-built Zoom plugin for Claude (repository anthropics/knowledge-work-plugins) lists exactly 3 operations for the Zoom QSS API, one for each of its 3 path templates. They have much in common: every one uses the GET method, every path ends in `qos_summary`, and every summary describes listing a QoS Summary. They differ in what they report on, in the placeholder the path takes, and in their tag, the label that groups operations.

| | Meetings | Webinars | Video SDK sessions |
|---|---|---|---|
| Lists the QoS Summary of | meeting participants | webinar participants | session users |
| Placeholder | `{meetingId}` | `{webinarId}` | `{sessionId}` |
| Tag | Dashboards | Dashboards | Video SDK Sessions |
| Operation ID | `dashboardMeetingParticipantsQOSSummary` | `dashboardWebinarParticipantsQOSSummary` | `sessionUsersQOSSummary` |

The full paths are:

```
GET /metrics/meetings/{meetingId}/participants/qos_summary
GET /metrics/webinars/{webinarId}/participants/qos_summary
GET /videosdk/sessions/{sessionId}/users/qos_summary
```

The meeting and webinar operations are close relatives. Both paths begin with `/metrics/`, both contain the segment `participants`, and both operation IDs start with `dashboard`. Together they make up the 2 operations under the Dashboards tag.

The third operation follows another pattern. Its path begins with `/videosdk/sessions/`, it uses the segment `users` where the others use `participants`, and its ID, `sessionUsersQOSSummary`, has no `dashboard` prefix. It is the only operation under Video SDK Sessions, the second of the API's 2 tags.